A freelancer has a gardening app that already extracts plant names and symptoms on the phone. Her client now wants deeper advice built on those results, and she needs to know what setup is involved before quoting the work.

Using Claude with Apple's Foundation Models framework, Apple's native Swift access to models, takes three steps in Anthropic's June 8, 2026 announcement:

1. Add Anthropic's Swift package to the project.
2. Sign in with an Anthropic API key.
3. Pass typed outputs from Apple's on-device pass into a Claude request.

The on-device pass is the first stage, in which Apple's local model handles a fast task such as extraction and returns typed Swift values. Here those values are the plant names and symptoms. The support works on iOS 27, iPadOS 27, macOS 27, visionOS 27 and watchOS 27.